**Worked example: create a Linear issue and move it to "In Progress"**

This example uses the Linear GraphQL API as documented by the linear-api skill in the Linear plugin of anthropics/claude-tag-plugins. Values in angle brackets are placeholders.

All three requests go to `POST https://api.linear.app/graphql`, the API's only endpoint. With a personal API key the headers are as follows, and the key has no "Bearer" prefix:

```
Authorization: ${LINEAR_API_KEY}
Content-Type: application/json
```

Had the credential been an OAuth2 token, the first header would read `Authorization: Bearer <token>`.

The first request creates the issue. `issueCreate(input)` has two required fields, `teamId` and `title`:

```graphql
issueCreate(input: { teamId: "<team id>", title: "Crash on launch", priority: 1 }) { success }
```

Here `priority` is an optional extra. The other optional fields are `description`, `stateId`, `assigneeId`, `labelIds`, `projectId`, `cycleId`, `parentId`, `estimate`, `dueDate`, `subscriberIds` and `sortOrder`.

The second request finds the target state. A workflow state such as "In Progress" or "Done" is identified by a UUID, which is looked up per team:

```graphql
team(id: "ENG") { states { nodes { id name type } } }
```

The third request sets `stateId` to the `id` of the node named "In Progress". `issueUpdate(id, input)` accepts any subset of the fields that `issueCreate` takes, so `stateId` alone is enough:

```graphql
issueUpdate(id: "<issue id>", input: { stateId: "<state UUID>" }) { success }
```

For many issues at once, the bulk forms are `issueBatchCreate(input: {issues: [...]})` and `issueBatchUpdate(ids, input)`.